Delivery timeouts set how fast an OTLP endpoint must respond when the Claude API sends it OpenTelemetry spans. For each request, the endpoint configured as the destination has 5 seconds to complete the TLS handshake and 5 seconds to send the response headers. A total limit also applies: each delivery times out after 10 seconds, and that total includes any resend.